For months, every upload from a biotech lab's build pipeline went straight to researchers using the protocol-formatting plugin. After a colleague tested a rollback script once, naming the build that was already live, new uploads stopped showing up.

The test pinned the plugin. In the Claude Enterprise Plugins API, `POST /v1/organizations/plugins/{plugin_id}` sets the served version (the one members receive), and each successful request pins the plugin to that version. Naming the version already served counts too: it pins an unpinned plugin, and later uploads are no longer served automatically.

The pin cannot be removed, either through the API or in claude.ai. The pipeline therefore needs a promote step after each upload, sending the new version's ID to the same endpoint with a `write:plugins` key:

```json
{"served_version_id": "pluginver_..."}
```